Kwame's purchasing assistant sometimes sits on a request for a long while, and occasionally the approval prompt never appears for the buyer. His code waits for the session to report that it has gone quiet, and only then looks for pending approvals.

That wait is the cause. In Managed Agents (beta) on the Claude API, a `session.status_idle` event can list the pending id in its `stop_reason.event_ids` field, but that event can come much later, or never.

The better trigger is the tool-use event itself. When an `agent.tool_use`, `agent.mcp_tool_use` or `agent.custom_tool_use` event arrives with `evaluated_permission` set to `ask`, the client should answer as soon as it arrives. Kwame changes his handler to prompt the buyer at that moment, then posts a `user.tool_confirmation` to `POST /v1/sessions/{session_id}/events` with that event's id as `tool_use_id` and `result` set to `"allow"` or `"deny"`.